Where brand pay-per-click (PPC) advertising and organic search overlap, the job is to tell brand paid intent apart from organic intent. One Claude marketplace skill does this with two inputs, approved query classification and aggregated keyword reports, while keeping the buckets of unknown queries intact. That skill is attribution-brand-cannibalization, part of the Attribution PPC & Organic - Automations.app plugin.